**Auto-pause** has its own switch in self-hosted Claude Managed Agents, apart from the steps that enable risk detection, the feature that reviews agent sessions. To enable it, go to the **Risk detection** page, click **More actions**, turn on **Auto-pause**, and confirm. Consider the effects first: a pause stops the agent's running sessions, blocks new ones, and ends its sandboxes, which a resume won't restore.